A help desk technician at a hospitality chain gets a mixed bag of Claude login tickets: one new hire had trouble signing up, and a manager asks whether her watch really got connected. He has been guessing from screenshots.

Several activity types in the Claude Compliance API feed, `GET /v1/compliance/activities`, concern sign-in. `abuse_decision_received` means an external anti-abuse service reported a consequential decision about a sign-in or sign-up attempt. `apple_watch_login_succeeded` means a user's Apple Watch was signed in to Claude through the Claude app on their iPhone. `anonymous_mobile_login_attempted` means an anonymous mobile login was attempted. For the watch question, he filters on one type:

```
GET /v1/compliance/activities?activity_types[]=apple_watch_login_succeeded
```